**Q: I figure `/compliance-check` in Anthropic's Legal Productivity Plugin wants a concrete description rather than a one-word label. Am I right?**

A: You are. `/compliance-check` runs a compliance check on a proposed action, product feature, marketing campaign or business initiative, and its skill file gives three tips for describing one. Be specific: "We want to email all our users" is better than "marketing campaign." Include the geography, because compliance requirements vary by jurisdiction. Mention what personal data is involved, since that drives most compliance requirements. The description is passed as the command's argument:

```
/compliance-check $ARGUMENTS
```

The resulting assessment is not legal advice and should be reviewed by qualified legal professionals.